An author has up to 1,024 characters to explain both the purpose of an Agent Skill and the situations in which Claude should use it. A line such as "Reviews contracts" covers only the purpose, so it still needs a statement of when the Skill applies. Leaving the text blank is not allowed, and XML tags are not permitted in it. The place for this text is the `description` field, one of the two required entries in the YAML frontmatter of the Skill's `SKILL.md` file:

```markdown
---
name: contract-review
description: Review contracts and list their key terms. Use when the user shares a contract and asks for a review.
---
```